A `PARTIAL` result with the analytics silently absent is what happens when portfolio analytics work goes to a read-only subagent. The work depends on holdings that earlier pulls return, may involve questions to the advisor and may save a portfolio, and a read-only `source-extract` subagent does none of those. So Claude handles the analytics platform (BlackRock Advisor Center, for example) itself, after the earlier sources have been pulled in parallel from a single message. That ordering is set by the `/pre-meeting` skill in Anthropic's Claude for Financial Advisors plugin.